# Three files, three views: attachments as Inference hooks deliver them

What an AI security server learns about a file depends on how the file reached Claude. The cases below concern the prompt frame, the request that Inference hooks (Claude Enterprise organizations only) send before inference starts.

**A text report.** It arrives as an `attachment` block with extracted text:

```json
{
  "type": "attachment",
  "file_name": "q2-report.txt",
  "media_type": "text/plain",
  "size_bytes": null,
  "text": "Q2 revenue grew 14% quarter over quarter..."
}
```

`file_name` is the original name or path, `media_type` is the attachment's media type, and `size_bytes` is the original file's size. `text` holds text content when there is any, which may be extracted document text, an audio transcript or link metadata. Here the size isn't known, so it is `null`.

**An image.** It is also an `attachment` block, but `file_name` and `text` are both `null`. The pixels are not included, because a prompt frame never holds raw attachment bytes. Across all block types, the fields that can't be `null` are `type`, a `text` block's `text`, and a `tool_result` block's `content` and `is_error`. Guard every other read.

**A file known only by path.** When Claude receives just the path, the transcript contains nothing from the file except the text that tools return from it.

File bytes belong to a short list of things a transcript never carries, along with system prompts, tool definitions and Claude's hidden reasoning. It does carry message text, prior turns, tool calls, tool results and extracted attachment text up to the current model call. Only a file frame, sent in organizations that have **Check files** on, can hold a file's bytes.